Continuation prefills and context-reminder prefills both placed text in the last assistant turn, which Claude Sonnet 5.6 rejects with a 400 error. In Messages API requests for this model, that content moves to the user side. Context reminders go in the user turn. A continuation becomes a user message along these lines, with the earlier output filled in: "Your previous response was interrupted and ended with `[previous_response]`. Continue from where you left off."